**Q: Does upgrading from `web_fetch_20250910` to `web_fetch_20260318` change anything about Zero Data Retention?**

Yes. Claude's web fetch tool is eligible for Zero Data Retention (ZDR), with restrictions that apply to Covered Models. However, `web_fetch_20260209` and later versions, including `web_fetch_20260318`, are not eligible for Legacy ZDR or EFS ZDR by default. The cause is dynamic filtering, in which Claude writes and runs code to filter fetched content.

The workaround is to set `allowed_callers` on the tool, shown here as a Python `tools` argument:

```python
tools=[{
    "type": "web_fetch_20260318",
    "name": "web_fetch",
    "allowed_callers": ["direct"],
}]
```

That setting turns dynamic filtering off, so you give up the token savings that filtering provides.